**`--border-width-regular`, `--color-border-primary` and `--border-radius-md`**

These three names are host style variables that Claude passes to an MCP App, a widget shown in a sandboxed iframe inside the conversation. With the variables written onto `:root`, they supply the width, color and corner radius of a card's border:

```css
.card {
  border: var(--border-width-regular, 0.5px) solid var(--color-border-primary);
  border-radius: var(--border-radius-md, 8px);
}
```

`--border-width-regular` has the fallback `0.5px` and `--border-radius-md` has the fallback `8px`. Fallbacks are there so the widget stays readable when rendered outside a host.